The campaign-plan skill in Anthropic's marketing plugin names five success metrics for an awareness campaign. Reach/impressions measures how many people saw the campaign. Brand mention volume measures the increase in brand conversations. Share of voice compares your mentions with competitors' mentions. Direct traffic counts people coming to your site unprompted, and social follower growth reflects audience building.